**Sending finished quotes to the office folder**

A landscaping company's estimating agent runs on Claude Managed Agents (beta) through a self-hosted Python SDK worker. Its working directory is `/workspace`, but the office collects finished quotes from `/srv/quotes`, and a scheduled script currently moves files between the two.

The script becomes unnecessary once the file tools can reach the office folder. Add `/srv/quotes` to `allowed_roots` (TypeScript: `allowedRoots`; Go: `AllowedRoots`), an option of `AgentToolContext`, the execution context for tool calls. It lists directories, in addition to the working directory, that `read`, `write`, `edit`, `glob` and `grep` can reach. Then give the full path `/srv/quotes` in the agent's system prompt so that final deliverables land there. A deliverables directory outside the working directory is possible with an SDK worker only.

The option is a file-tool guardrail, not a sandbox, and it has no effect on `bash`.